**Prefill alternatives, matched to goals**

The alternatives to a prefill (a final `assistant` message that Claude continues) share one first step in the Messages API: make the last entry in `messages` a `user` message. After that, the goal decides the tool.

* Schema-following JSON calls for structured outputs.
* Any other output format gets described in the system prompt, the request's `system` field.
* Avoiding a preamble means asking in the system prompt for a direct answer.

These options matter on all models other than Claude 4.5 and earlier, which return a 400 error for a prefill.